**How ranked permission policies combine in the Enterprise Admin Console**

The Enterprise Admin Console is Anthropic's hosted, browser-based way to configure Claude Desktop 3P, the deployment in which the app sends model requests to an organization's own inference provider. A permission policy gives one group settings that differ from the organization-wide ones. Each group can have one policy, so a person in several groups can have several. Policies are ranked in the order shown on the **Permission policies** page, and an administrator drags them to change that order.

The general rule works one setting at a time. Most settings come from the highest-ranked policy that sets them, and a setting that no policy sets keeps its organization-wide value. Several kinds of setting follow other rules, including these three.

Managed MCP servers accumulate: the user receives every server that any of their policies selects. Suppose the first policy turns Code off and selects the wiki server, while the second sets a token limit and selects the tickets server. Someone in both groups ends up with Code off, the token limit, and both servers.

The connection comes from the highest-ranked policy that sets **Inference provider** or any other connection setting, and a single request header counts. If the first policy only adds a header and the second has its own connection, a member of both groups gets the organization-wide connection plus that header. Nothing from the second policy's connection or model settings reaches them.

OpenTelemetry settings, the token limit, the banner, Auto mode rules, and Claude.ai data import settings are each decided by one policy. For each of the five, only the highest-ranked policy that sets any part of it applies. Parts that this policy leaves unset keep the organization-wide value instead of coming from a lower-ranked policy.